A playwright likes to speak her work aloud. For production notes she often changes her mind mid-sentence and wants only the corrected version on the page. For a character's halting speech, she wants every word exactly as she said it.

Quick write, the beta feature of Claude Desktop announced on December 17, 2026 for dictating with Claude into other apps, handles both cases through one setting. By default, quick write cleans up what the user says, which means she can correct herself as she talks. That default suits the production notes. When she needs her exact words for the dialogue, she turns off the setting named Clean up dictation. With it off, quick write gives her the words she spoke instead of a cleaned-up version.